Next sprint, the team behind a ski resort's lift-operations agent plans to add central monitoring, company login for staff, and an external store for secrets. Their network engineer asks which new outbound paths each addition brings.

With self-hosted Claude Managed Agents, these destinations appear only when configured. Monitoring through an OpenTelemetry collector adds a connection from the server to that collector. Single sign-on adds the identity providers that the team lists. A secret manager or a key management service adds that service, along with the services that issue the server's credential for it, which may be separate hosts. Any other service that the team configures the server to call becomes a destination as well.

These paths come on top of the server's other destinations, such as its database and its inference provider, the service that answers its model calls.